A data journalist using a research chatbot would like it to run small scripts on figures it finds online, and she is surprised that it has no command line.

In the Chat SDK × Claude Managed Agents quickstart (anthropics/claude-quickstarts), bash is disabled on purpose. The analyst does its research with web search and fetch, which means it reads untrusted web pages, and that is the project's stated reason for leaving the shell off. Re-enabling bash is one of the listed extensions, but the project's `CLAUDE.md` attaches a condition: do it only with an approval surface. If the journalist's developer wants to turn bash back on, that approval surface has to be part of the change. The reasoning is laid out in the project's `skill.md` under "Why bash is off".